When a destination spreadsheet treats every factor equally but the traveler cares more about some of them, the comparison can be revised in the same conversation. A food and culture enthusiast can get a weighted score column that favors those two dimensions, and someone who speaks none of the local languages can get a new language barrier rating. Criteria can also shift toward adventure activities or family-friendliness. Each change comes from sending the Claude app a follow-up prompt about the spreadsheet it built.